`ChangeQuerySettings()` on `IMeetingAICompanionQueryHelper` sets who can ask AI Query questions in the Zoom Meeting SDK for Windows, and it is host-only. The Zoom plugin's AI Companion example in anthropics/knowledge-work-plugins calls it only after `CanChangeQuerySetting(canChange)` returns `SDKERR_SUCCESS` with `canChange` true. `GetSelectedQuerySetting()` returns the current `MeetingAICompanionQuerySettingOptions` value.

```cpp
bool canChange = false;
SDKError err = queryHelper->CanChangeQuerySetting(canChange);
if (err == SDKERR_SUCCESS && canChange) {
    queryHelper->ChangeQuerySettings(
        MeetingAICompanionQuerySettingOptions_WhenParticipantsJoin);
    
    MeetingAICompanionQuerySettingOptions currentSetting = 
        queryHelper->GetSelectedQuerySetting();
}
```